The renewal function in a solar-panel proposal writer runs to dozens of lines, and a new hire offers to cut it down to one POST and a retry loop. Each installer pays for its own Claude usage through Linked billing, part of Claude Platform OAuth (in beta).

The length has a cause. A refresh replaces the refresh token that you sent, and a replaced token that arrives again after 30 seconds gets `invalid_grant` and ends the customer's connection. Anthropic's Python full refresh sample therefore does four things to avoid an unsafe resend:

1. It takes a lock per connection.
2. It saves a hold on the stored tokens before sending.
3. It allows at most one quick second request.
4. After success, it retries only the secret-store write.

A comment above the first request rules out the retry loop:

```python
# Don't add retries: a late retry ends the customer's link.
```